**Recipe: logging lost reasoning in a Go service that routes turns between Claude models**

A router that picks a model per turn on the Claude API can lose thinking blocks, the blocks that carry a model's reasoning, without seeing a failure. These steps make the loss visible when Claude Fable 5.2 or Claude Mythos 5.2 is among the routes.

**1. Forward the full history on every turn.** There is no need to filter thinking blocks by model. When the receiving model can't read a block, the API drops it, doesn't bill it, and lets the request succeed. This holds for the switch away and for the switch back.

**2. Send the beta header `thinking-binding-controls-2026-08-01`.** With it, the response lists every block dropped on a model switch.

**3. Read the field under the right name.** In Go it is `InputTransformations`, the same spelling as in C#. A Java or PHP service reads `inputTransformations`, and the API's own name is `input_transformations`.

**4. Compare the log with the expected behavior.**

| Route | Reasoning |
| --- | --- |
| Most models to Claude Fable 5.2 or Claude Mythos 5.2 | Kept |
| Between Claude Fable 5.2 and Claude Mythos 5.2 | Kept |
| Claude Opus 5.6 or Claude Sonnet 5.6 to either 5.2 model | Dropped |
| Either 5.2 model to Claude Opus 5.6 | Kept |
| Either 5.2 model to any other model | The 5.2 model's reasoning is dropped for those turns |

**5. Include retries.** A retry on one of Claude Fable 5.2's permitted fallback targets counts as a turn on another model, so the same rules for leaving Claude Fable 5.2 apply to it.